**I've been using `workspace_id` on `platform_memory_created` events as the workspace that owns the memory store. Safe?**

Not always. In the Claude Compliance API feed (`GET /v1/compliance/activities`), `platform_memory_created` records the creation of an agent memory document, and its `workspace_id` (for example `"wrkspc_01HX..."`) describes the request: it is the workspace the request was scoped to. With organization-scoped credentials, that value is the organization's default workspace. If the memory store is account-scoped, the ID can differ from the workspace in which the store was created. The field is also optional and may be null. To identify the store itself, rely on `memory_store_id`.